**Readable names instead of Object IDs for Entra group matching**

By default, a groups claim added to a Microsoft Entra ID app registration contains group Object IDs, and a Claude apps gateway then needs those IDs in `managed.policies.match.groups`. Administrators who prefer human-readable names can use App Roles: define and assign them in Entra, then point the gateway at them with `oidc.groups_claim: roles`. Whichever route you take, Claude Code developers sign in through Entra with `oidc.issuer` set to `https://login.microsoftonline.com/<tenant-id>/v2.0`.